**How to run a brand audit on a folder of exports in Claude Cowork**

These steps use Claude Cowork with Claude Opus 5.5 to check marketing images against brand and legal rules.

1. Collect the brand-guidelines PDF, the legal sheet and the asset exports (PNG/JPEG) in one folder.
2. Point a Claude Cowork project at that folder.
3. Write a prompt that names the reference files, lists what to flag, sets the grouping and asks for a pass count:

```
Audit every PNG and JPG in this folder against brand-meridian-2025-q2.pdf and legal-required-copy.txt.

Flag:
- the old 2024 logo
- off-brand hex codes (#0052B3 instead of #004B9F, #D4AF37 instead of #C9A961)
- missing or undersized legal copy

Group by violation type. For each one give me filename, issue, guideline value, asset value, and confidence. End with how many assets passed all checks.
```

4. Send the prompt. Claude reads the guide and the legal sheet, then checks each asset in the folder against them.
5. Read the report, which has three parts. The violation list is grouped by type, and each entry gives the filename, the issue, the guideline value beside the value found in the asset, and a confidence rating. A count states how many assets are compliant. A short "less certain" block names the items that you should open yourself.

The last paragraph of the prompt determines the shape of the report. Opus 5.5 follows format instructions of this kind closely, so naming the grouping and the fields per item produces a structured list that a team can act on instead of prose. You can also name the groups outright, for example Logo, Color, Legal and Claims.